The tres-wallets-upload skill, part of the TRES Finance plugin for Claude Code, depends on the TRES Finance MCP server being connected. Its frontmatter states the requirement in the `compatibility` field:

```yaml
compatibility: "Requires TRES Finance MCP connected (https://ai.tres.finance/mcp)"
```

The skill onboards on-chain wallets and exchange accounts into Tres Finance, and it uses that server for API steps such as reading the schema and creating wallets in a batch.